The `id` field of a Message Batch object in the Claude API is a string that uniquely identifies the batch, a group of Messages requests submitted together through the beta `POST /v1/messages/batches` endpoint. A sample value is `msgbatch_013Zva2CMHLNnXjNJJKqJ2EF`. The format and the length of these IDs may change over time, so code should not depend on the shape of that sample.